**Q: If my plugin has a permission hook that approves a call, can it override the deny rules in `claude plugin eval`?**

No. Claude Code 2.1.327, released on November 17, 2026, changed `claude plugin eval` to keep its deny rules over a plugin's permission hook. When the hook approves something that those rules deny, the deny rules win.

The release added a second behavior that plugin authors will notice: `claude plugin eval` flags the calls that the hook let through. So a call covered by a deny rule stays denied regardless of the hook, and a call that the hook did let through gets flagged.